**Is the PagerDuty thing in the Claude marketplace actually from PagerDuty, or did some third party build it?**

The Claude marketplace listing presents it as official. Its description reads "Official PagerDuty-hosted MCP: Manage incidents, services and on-call schedules", so according to the listing the MCP, the connection that supplies Claude with PagerDuty tools, is hosted by PagerDuty itself. The three areas named in that headline are incidents, services and on-call schedules. The listing carries an "Add to Claude" link for adding the connector, which then works with your PagerDuty account.